**Reading Allo's tool names by verb**

Every tool that the Claude marketplace listing names for the Allo plugin opens with `allo_`. Most names continue with a verb and then an object, as in `allo_get_calendar`, `allo_get_me` or `allo_get_call_flow`. One name reverses that order: `allo_crm_search` puts the object, the CRM (customer relationship management system), before the action. Sorting the note, thread, conversation item, summary template and agent tools by verb shows how those groups line up.

The verb *create* appears with contact notes (`allo_create_contact_note`), conversation notes (`allo_create_conversation_note`), threads (`allo_create_thread`) and summary templates (`allo_create_summary_template`).

Under *get* fall `allo_get_conversation_note`, `allo_get_conversation_item`, `allo_get_summary_template` and `allo_get_agent`. A batch variant, `allo_batch_get_conversation_items`, takes the plural form of its object. For threads, the corresponding lookup is named `allo_find_thread`.

*Add* marks `allo_add_thread_comment` among the thread tools and `allo_add_agent_knowledge_website` among the agent tools.

Four names use *delete*: `allo_delete_contact_note`, `allo_delete_conversation_note`, `allo_delete_summary_template` and `allo_delete_agent_knowledge`.

Viewed this way, conversation notes and summary templates share the same set of three verbs: create, get and delete. The agent tools are less symmetrical in wording, since the add tool names an agent knowledge website while the delete tool names agent knowledge alone. The listing gives the names without describing what each tool accepts or returns.